**Q: On my work laptop, one of my Claude Code skills has lost its pre-approved tools. It's the only one with `hooks` in its frontmatter. Could that be related?**

It could. When your organization's managed settings list `hooks` in `strictPluginOnlyCustomization`, a personal or project skill whose frontmatter declares `hooks` loses its `allowed-tools` pre-approval, the grant that lets Claude use listed tools without prompting you. Certain exempt skills keep it.

To check, type `/status` in a Claude Code session. If the output shows `Enterprise managed settings`, ask your administrator whether `strictPluginOnlyCustomization` lists `hooks`. A yes points to that setting as the likely cause.